**What comes out of `stream.each` when tools are involved?**

*Experienced with the Claude API, newer to its Ruby SDK. If I pass `tools:` to `client.messages.stream` and iterate over the stream directly, do I see only the raw events?*

You see more than that. On a new stream created with `tools:`, `stream.each` yields the raw events together with helper events supplied by the Ruby SDK. Both kinds come through the same loop, so check the class of an event to pick out the ones you need. `Anthropic::Streaming::InputJsonEvent` is the event to look for when you want fragments of a tool's input:

```ruby
stream.each do |event|
  print(event.partial_json) if event.is_a?(Anthropic::Streaming::InputJsonEvent)
end
```

In this code, `stream` is a freshly created stream that nothing has read yet.